"Do we have to redesign how we shorten chats?" asks the maintainer of a board-game rules bot on `claude-sonnet-5-5`. The bot keeps a player's latest questions after each summary, but it removes Claude's thinking blocks before storing replies.

No redesign is needed. On the Claude API, compaction (beta, header `compact-2026-09-04`) replaces older messages with a summary in a compaction block. Models with preserved thinking check earlier thinking blocks against the conversation that produced them. The interaction between these two matters only to an application that does both of the following:

1. It sends thinking blocks back to a model with preserved thinking.
2. It keeps turns after the compaction block, or after its own summary or cut.

The rules bot does the second and skips the first, so it can ignore the conditions. They would start to apply if the maintainer began returning thinking blocks.